Starting a release of the Claude Agent SDK for Python means supplying two values when manually triggering the GitHub Actions workflow in `.github/workflows/publish.yml`. The Claude Code CLI release to bundle, either a number like `2.0.0` or the word `latest`, goes in the `claude_code_version` input. The number under which the package itself is published, such as `0.1.5`, goes in the `version` input.